At a retailer's board meeting, the CFO stayed throughout, an outside lawyer sat in, and two bankers came in for a single agenda item and left. A junior attorney writing it up asks how to list all these non-directors.

According to the board-minutes skill in Anthropic's corporate-legal plugin, management attendees such as the CFO, CAO or CTO are typically listed separately from directors. The skill has Claude ask who from management attended.

Guests are their own category. Claude asks whether outside counsel was present, with name and firm, and whether investment bankers, auditors or other advisors attended. A guest who attended for specific agenda items only has attendance noted as limited to that item. In the retailer's minutes, then, the two bankers appear as attending for their one item.